**Seeing participants who joined earlier**

Someone who enters a Zoom Video SDK session midway needs the videos of the people who are already there. The web example in the Zoom plugin for Claude pauses for 500 ms to let the participant list load, fetches everyone with `client.getAllUser()`, and calls `stream.attachVideo()` when two conditions hold: the user's `bVideoOn` flag is true and the `userId` differs from the current user's. The Session Join Pattern names this routine `renderExistingParticipants()` and awaits it at the end of `startMedia()`.

```javascript
// Render existing participants (for mid-session join)
await renderExistingParticipants();
```